**Version pinning for production callers in Managed Agents**

Version pinning means passing an explicit version number along with the agent ID when opening a Managed Agents session. Production callers should do this instead of passing the bare ID. A pinned caller does not see new versions until one is promoted, whereas a caller using the bare ID picks up a new prompt on its very next session. In the Anthropic Python SDK the pinned form looks like this:

```python
session = client.beta.sessions.create(
    agent={"type": "agent", "id": AGENT_ID, "version": version},
    environment_id=ENV_ID,
)
```